Add Federation Rule Workspace, the Claude API beta endpoint at `POST /v1/organizations/federation_rules/{federation_rule_id}/workspaces`, is idempotent. The first call enables a workload identity federation rule for the workspace named in `workspace_id`. If the rule is already enabled for that workspace, a repeated call returns the existing enablement. Archived rules are an exception to normal handling, since the endpoint rejects them with HTTP 400.